`client.messages.count_tokens` and `client.messages.countTokens` are two spellings of the same Claude API token counting method. The underscore form belongs to the Anthropic Python SDK, and the camel-case form belongs to the TypeScript SDK. Both take a model ID, which should match the inference model, plus a messages list. The result field keeps one name in both languages, `.input_tokens`.

```python
resp = client.messages.count_tokens(model=model, messages=messages)
print(resp.input_tokens)
```

```typescript
const resp = await client.messages.countTokens({model, messages});
console.log(resp.input_tokens);
```